**Does the MCP Inspector container need `--init`?**

Stdio MCP servers, meaning Model Context Protocol servers that the MCP Inspector spawns as processes, leave processes behind when they are started through `npx`. In the container `ghcr.io/modelcontextprotocol/inspector`, those leftovers are reaped and signals are forwarded with no extra flag, so `--init` can be left off the `docker run` command. The exception is a run that replaces the entrypoint, where `--init` should be added. The default entrypoint that handles reaping and signals is `tini`.